Writing Slack messages and finding things in Slack each get their own guidance in the Slack plugin for Claude Code, from Anthropic's `knowledge-work-plugins` GitHub repository. That guidance is packaged as two skills. Advice on effectively searching Slack for messages, files, channels and people is in the skill called slack-search. Guidance on composing well-formatted messages with the mrkdwn formatting syntax is in the skill called slack-messaging.